The anthropic-java-aws module lives inside the Anthropic Java SDK repository, anthropics/anthropic-sdk-java. It keeps a changelog of its own, and the releases recorded there carry the module's own version numbers. Two examples are version 0.2.0, dated 2026-04-09, and version 0.3.0, dated 2026-05-11. A Java developer tracking changes to anthropic-java-aws should read that module's changelog and refer to its releases by those numbers.